**Q: Has Claude Tag ever found a root cause that engineers probably would have missed at first?**

Mike Chen, head of engineering at NavigateAI, described such a case in Anthropic's "The Claude Tag guide for startups," calling it the company's biggest "wow!" moment with Claude Tag. The team was debugging a load issue that seemed to be caused by a customer, since that customer's calls were failing. Chen said a normal human response would have been to keep chasing the customer. Because Claude had access to so many other data sources, he said, it found that the load came from an uninstrumented internal cron job running at the same time.